A `web_fetch_result` object is what the Claude API's web fetch tool returns on success. It contains the fetched `url`, a `document` block under `content`, and a `retrieved_at` timestamp. For a PDF, the document's `source` holds base64-encoded data:

```json
{
  "type": "web_fetch_result",
  "url": "https://example.com/paper.pdf",
  "content": {
    "type": "document",
    "source": {
      "type": "base64",
      "media_type": "application/pdf",
      "data": "JVBERi0xLjQKJcOkw7zDtsOfCjIgMCBvYmo..."
    },
    "citations": { "enabled": true }
  },
  "retrieved_at": "2025-08-25T10:30:02Z"
}
```